**Q: New to MCP Events. When my client polls for events, who decides how often? Do I just pick an interval?**

The server gets a say. In SEP-3415, the MCP Events extension proposal created 2026-10-05, poll delivery uses `events/poll` requests, and the `nextPollMs` value lets the server control polling frequency dynamically. Clients SHOULD respect it, so follow the server's `nextPollMs` instead of sticking to a hard-coded interval. It may not be the only constraint you face, because enterprise deployments may impose additional rate limits on top of it.